**I've exported `ANTHROPIC_AUTH_TOKEN`. In Python, how do I fetch my organization's ID and name from the Claude Admin API, and do I pass the token in somewhere?**

There's nothing to pass. The Python SDK's default client reads the access token from `ANTHROPIC_AUTH_TOKEN`, and `client.organization.retrieve()` calls the organization info endpoint:

```python
import anthropic

client = anthropic.Anthropic()

organization = client.organization.retrieve()

print(f"id: {organization.id}")
print(f"name: {organization.name}")
```

Run the script from the shell where you exported the `org:admin` token, and make sure `ANTHROPIC_API_KEY` is unset there. While that variable is set, the client uses the key and not your token. The token is short-lived, so a 401 later on calls for a fresh export.